**Export codes for balance and asset data in TRES Finance**

To export balance or asset data from TRES Finance, the `exportFormat` must be the exact catalog code. DAILY_ASSET_PRICING gives Asset Fiat Values, REEVALUATION gives the Revaluation Report, and INTERNAL_ACCOUNTS_BALANCES gives Wallet Balances. RAW_BALANCES and RAW_BALANCES_V2 give Asset Balances and Asset Balances V2. BALANCE_TRENDS gives Balance Trends, COST_BASIS_STACK_PER_ASSET gives Cost Basis Stack Per Asset, and ARCHIVED_BALANCES gives Asset Balances - Archives, which is flagged for special handling. These eight share the `entitiesType` ASSETS in the TRES Finance plugin's tres-report-create skill.